Each Monday, a neuroscience PhD student skims journal alerts for an hour, then opens Claude and retypes the same paragraph describing his project. He wants to know whether a course would leave him with anything concrete or only general advice.

In AI Fluency for Scientists (beta), offered through Claude Academy, learners build three things as they go. The first is a workspace where Claude already knows their research, so they can stop explaining it. The second is an agent that finds the new papers in their field and reports to them every week. The third is a five-task benchmark that shows whether a new model is better at their work.

For this student, the workspace removes the retyped paragraph, and the weekly agent takes on the search for new papers that fills his Monday hour.